A person who tells Claude to deliver a one-page summary, in bullet points, in a plain style and with only the main findings is defining the output itself: its length, format, style and level of detail. Claude Academy's course "AI Fluency: Framework Foundations" asks learners to plan this for every task in their project. The AI Fluency Framework's term for specifying outputs this way is Product Description.